**Q: Claude Code mods are terminal-only, aren't they? I mostly work in VS Code.**

They aren't limited to the terminal. A mod, which is a plugin of JavaScript or TypeScript event handlers that changes how Claude Code looks and behaves, works in three places:

* The Claude Code CLI
* The Code tab of the Claude Desktop app
* The VS Code extension

You can therefore use mods from VS Code. In the Claude Desktop app, the Code tab is the place where they work. Other ways of running Claude Code, such as `claude -p` and cloud sessions, are outside this list, so check how mods behave there before you depend on one.